A three-year user called a UI update a disaster and threatened to switch. In Anthropic's example, Claude turned that complaint into a JSON object with `"sentiment": "negative"`, an array of strings under `"key_issues"`, and an array of objects under `"action_items"`, including this one:

```json
{
  "team": "Product",
  "task": "Conduct usability testing and iterate on UI based on findings"
}
```

The object matched the keys that the prompt had listed by name, an instance of the technique called specifying the output format.